The Executive Summary opens the content of the brief written by the estate-and-tax-brief skill in Anthropic's Claude for Financial Advisors plugin. It runs two or three plain-English sentences on the household's overall estate-funding picture, and if a source never answered, it says so instead of summarizing a picture it couldn't see. Only the brief's title, a prepared-on or confidentiality line, and the standing not-legal-advice note may precede it, with that note placed directly above. No content section may come earlier.